Gaps in a delivered result can come from blocked access to certain sources or from a task that ended early, and asking Claude which sources or channels it searched is the way to investigate. A vague request is a separate problem. Its remedy is a rewrite, sent as a reply in the thread, that names the desired result, its form, the priorities and the places to look. Both fixes belong to reviewing work from Claude Tag.